**Q: I'm building admin tooling in Go for our organization. Which Anthropic Go SDK version covers analytics, spend limits and roles?**

Start from 1.77.0, released 2026-09-30. That version of anthropic-sdk-go made the Organization API endpoints generally available (GA) and added these to the Admin API:

- Claude Enterprise analytics
- per-user usage and cost reports
- spend limits
- RBAC (role-based access control) groups and roles
- Plugins and Plugin Marketplaces

It also allowed removing a plugin's org-wide installation setting. Listing spend limits came separately: version 1.78.0, released the same day, added the list spend limits endpoint. Use at least 1.78.0 if your tool needs that list.